**We're on Claude Enterprise and avoid building on beta features. Does that policy still rule out inference hooks?**

It doesn't. Anthropic took inference hooks out of beta on October 20, 2026, and the change was announced for Claude Enterprise organizations, which matches your setup. If your team's feature list predates that day, the beta label on inference hooks is out of date.

Don't extend that status to everything announced on the same date. Organization webhooks, a separate Admin API feature with a similar-sounding name, were added on October 20, 2026 as a beta using the `webhooks-2026-10-07` header, so your no-beta policy would have applied to them at launch.